# Design note: tool names and data scope in the Agent SDK workshop

Anthropic's Agent SDK workshop gives its Python agents mock tools through MCP servers. Two properties determine whether a tool call succeeds: the name under which the tool is registered and the data behind it.

## Naming

The Claude Agent SDK builds each MCP tool name from three parts:

```
mcp__{server_key}__{tool_name}
```

The `server_key` comes from the dictionary passed as `mcp_servers={...}`. It is the key that the developer typed there, not the internal name that the server gives itself. Entries in `allowed_tools` have to use the same key. A mismatch is the usual reason for "Error: Tool 'mcp__X__Y' not found", which reports a call to an unregistered tool.

| Part of the workshop | Server key | Tool names |
|---|---|---|
| Guided demo | `"research"` | `mcp__research__*` |
| Support breakout tools | `"support"` | `mcp__support__*` |

The demo's key is set in `build_options()` in `agent.py`. In the breakouts, the key equals the category name.

## Data scope

A correctly named tool can still return nothing useful, since the mock tools know only the fictional companies, customers and services in their data files. Asking about a real business produces "No news found for 'Apple'" or "No customer data available".

Three companies exist in the guided demo: Tinplate Merchant Systems, Bucklefern Commerce Holdings and Ironvane Freight Systems. Every breakout has separate data, and `data/*.json` shows what it contains.

The two failures call for different responses. A "not found" tool error requires a fix to the names in the code. A missing-data message lists the entries that are known, so the agent will usually recover by itself.